**Q: I've run paid campaigns for years and usually concentrate most of the money on the one channel I trust, with a slice held back for experiments. Is that in line with Anthropic's marketing plugin?**

It is. The budget optimization principles in the plugin's campaign-plan skill say to start with your highest-confidence channel and allocate 60-70% of the paid budget there. Note that the 60-70% figure applies to the paid budget specifically. The same principles say to reserve 15-20% for testing new channels or tactics. If search ads were your highest-confidence channel, for example, they would take the 60-70% share, and the reserve would pay for trying a channel or tactic you haven't used. The skill is in the anthropics/knowledge-work-plugins repository.